**When usage credits run out mid-session in Claude Code**

Usage credits can run out partway through a Claude Code session. For one mode, that used to be a silent failure, and on August 4, 2026, Claude Code 2.1.221 replaced the silence with a report on the stream. The mode that received this change was fast mode.